**I figured a security feature would fail closed out of the box. Is that how Inference hooks start, or must I change something?**

They start fail open. When a Claude Enterprise organization first saves its Inference hooks endpoint, **Mode** is **Allow the request** and the prompt verdict timeout is 5,000ms. With that mode, a request proceeds to the model without inspection when your AI security server is unreachable or its verdict times out. To fail closed, select **Block the request** under **Failure handling**.

The two settings save differently. **Mode** saves the moment you select an option, with no further click. A new value in **Prompt verdict timeout (ms)** is stored only after you click **Save changes**.